The second configuration in Anthropic's two-configuration Terraform pattern manages Managed Agents resources in a Claude API workspace that the first configuration created, along with a federation rule for that workspace. It runs with a credential for the new workspace. Its provider block should set `workspace_id`, which makes the provider stop if the credential turns out to act in some other workspace.